Before connecting anything to Claude, Mei makes a checklist. Her skincare shop sells through Shopify, advertises on TikTok and Meta, buys search ads from Google and Microsoft, and tracks wholesale leads in HubSpot. She needs to know whether one plugin reaches all of them.

Every item on her list appears in the Claude marketplace listing for Funnel, a plugin for cross-channel marketing analytics. The platforms it names are Google Ads, Facebook Ads (Meta), TikTok Ads, LinkedIn Ads, Google Analytics, Microsoft Advertising (Bing Ads), Shopify and HubSpot. Beyond those eight, the listing says Funnel covers "600+ other platforms". Should Mei later start advertising on LinkedIn or want her Google Analytics data included, both are already among the named platforms.